**Q: I came across something called Streamline Icons. Is that an official Anthropic product, or does someone else make it?**

Someone else makes it. Streamline Icons is a plugin listed in the Claude marketplace on claude.com, and its listing names Streamline as the maker. The same listing carries the label "Anthropic verified". These are two separate pieces of information: Streamline is the company credited with making the plugin, while "Anthropic verified" is a mark shown on its marketplace entry. The plugin's purpose, as the listing describes it, is to insert PNG and SVG icons, illustrations, elements and emojis from Streamline, along with assets from several open-source sets.